Ruta keeps a hand-maintained list of the Claude agents allowed through her logistics firm's gateway. One channel has started getting 403, and she needs the right value to add.

In Claude Tag's federated agent access, each agent is identified by a subject. The first place to find it is the channel's **Advanced** tab, where Ruta can copy the channel's subject. If the tab doesn't show one, or her rule already lists it, she has the gateway log the verified subject of each rejected request and reads it from there.

A logged subject can belong to an agent that several channels share, so it may not be unique to this channel. Before adding it, she checks that it starts with her **Subject prefix**, `wimse://identity.anthropic.com/org/<your organization ID>/agent/`.